An organization that wants to pay for a partner's Claude-powered software through its relationship with Anthropic has two routes: buying through the marketplace with part of an Anthropic commitment (if eligible), or linking its billing so that Anthropic charges it directly for Claude usage in a product that supports this. These routes are called Claude Marketplace purchases and linked billing, and the partner products they apply to appear on the "Agents and products" page of Claude Marketplace.